Inspect is Ramp's internal background agent, and it runs on Modal in the background. Ramp CTO Rahul Sengottuvelu called it "basically a digital coworker" in Anthropic's "Office Hours with Boris Cherny" interview. He said Ramp has tried to give Inspect all the tools that a Ramp builder, meaning a product engineer or a design person, would have. His list included GitHub, Linear, Slack, Datadog and Sentry, along with various other tools.